A retailer's legal team wrote its own internal rule years ago about when stores may use contractors, and a staff attorney wonders whether Claude will follow it or ignore it when reviewing a proposed merchandiser engagement. The worker-classification skill in Anthropic's employment-legal plugin handles such a rule, which it calls a house classification policy, on one condition: the policy has to be recorded in the plugin's config file.

```
~/.claude/plugins/config/claude-for-legal/employment-legal/CLAUDE.md
```

If that file records the company's house classification policy, the skill tells Claude to apply it first. Claude still researches the legal test for the jurisdiction and purpose, and it flags any tension between the house policy and that researched test. If the retailer's rule points one way and the researched test points another, the attorney is shown the tension.